**`client.beta.organization.claude_tag.bundles.domains.update`: allow to block**

`client.beta.organization.claude_tag.bundles.domains.update` edits a domain entry, which is a Bundle's allow or block rule, from the Python SDK. Here it converts an allow entry into a block entry for every request to the entry's hosts:

```python
import anthropic

client = anthropic.Anthropic()

domain = client.beta.organization.claude_tag.bundles.domains.update(
    "apr_01Tk7mWb4XcQ9dF2yLs8Vn3e",
    bundle_id="capp_011CZkZjLP1cWxj5EtMmdgbq",
    match={"ports": None, "methods": None, "path_patterns": None},
    action={"type": "block"},
)

print(domain.action.type)
```

The three `None` values satisfy the requirement that `ports`, `methods`, and `path_patterns` accompany a switched `action`. The Claude Tag API is a beta for Claude Enterprise organizations only.